**Troubleshooting: unexpected context window in Claude Code sessions on a Claude apps gateway**

*Expected behavior.* On Claude Code v2.1.334 or later, a terminal session signed in to a Claude apps gateway through `/login` gets the 1M context window for the Fable models, Haiku 5.5, Sonnet 5 and later, and Opus 4.7 and later. By default it compacts near 400K tokens, the auto-compact window tuned for these models.

**Symptom: a 1M session compacts only at about 967K tokens.**
Claude Code behaved this way before v2.1.334. Have the developer update to get the current defaults.

**Symptom: an Opus or Fable model has a 200K window unless its ID ends in `[1m]`.**
Claude Code versions before v2.1.287 treated the Opus and Fable models as 200K models unless the model ID carried that suffix. An update is the fix here too.

**Symptom: every model has a 200K window on an up-to-date client.**
Look in the matching policy's `env` block for `CLAUDE_CODE_DISABLE_1M_CONTEXT: "1"`. That variable turns off 1M context, after which Claude Code treats all models as having 200K. In interactive sessions it takes effect once the developer has approved it in the security approval dialog.

**Symptom: an alias from the gateway's `models` list doesn't get the window of the model behind it.**
Claude Code doesn't read an alias's `upstream_model` when it sizes the context window. An alias that Claude Code doesn't recognize needs its window corrected separately, by the procedure for a gateway or custom model ID.